**`thinking-binding-controls-2026-08-01`: testing for prefix check failures**

The `thinking-binding-controls-2026-08-01` beta header lets you test Messages API code before migrating to Claude Fable 5.2. That model returns a 400 error when a request fails the prefix check, which catches changes to `system`, `tools`, or earlier messages when thinking blocks are sent back. If your code builds the `messages` array itself, run a session with this header and setting:

```text
anthropic-beta: thinking-binding-controls-2026-08-01
thinking.block_binding.prefix_mismatch_behavior = "drop_block"
```

Log `input_transformations` during the session, and fix every `prefix_binding_mismatch` entry that appears.